# OSS Scanner: A Briefing

**What happened.** On Oct 8, 2026, Anthropic announced that OSS Scanner was available for open-source projects. It is a new service aimed at open-source maintainers, and it is opt-in: a project is scanned under the service after it joins.

**What the service does.** Once a project has joined, OSS Scanner examines it regularly and in depth. The scanning is done by the models Anthropic calls its strongest, a group that includes Claude Mythos. Participation costs the project nothing.

**What a project receives.** The output of a scan is a report about a vulnerability. Every report carries two things: a reproducer that is self-contained, and an explanation of the vulnerability. A third item, a candidate patch, is attached when one exists, so some reports arrive without a proposed fix.

**Who can take part.** The service is meant for projects with a critical impact on infrastructure and user security. Anthropic decides eligibility case by case, which means that being open source does not by itself qualify a project.

**In brief**

| Item | Detail |
|---|---|
| Announced | Oct 8, 2026 |
| Audience | Open-source maintainers |
| Participation | Opt-in |
| Price | No cost to joining projects |
| Scanning models | Anthropic's strongest, Claude Mythos among them |
| Eligibility | Case by case; critical impact on infrastructure and user security |